**400 vs 404 on transparency log tile requests: what's the difference?**

A `400` means the path is malformed: a bad `level`, `index`, or partial-tile width. A `404` is what you get for a tile position beyond the current tree size. These rules cover both tile endpoints of the Access Transparency transparency log (beta, Compliance API):

- `GET /v1/compliance/transparency_log/tile/{level}/{index}` for hash tiles
- `GET /v1/compliance/transparency_log/tile/entries/{index}` for entry bundles

Two other situations can also produce `404`. A partial tile's URL can return it once that tile has filled, in which case you fetch the full tile. Every transparency log endpoint also returns it until your organization's log has been created.